**Dispatch and its beta status**

Dispatch, the Claude Cowork feature for messaging Claude from a phone so that it would work on the user's computer, was offered as a limited beta. That status belongs to the period before its retirement, since Dispatch has now been retired. An accurate summary therefore has two parts: Dispatch was a limited beta feature while it ran, and it is a retired feature today.